**Tracing variables are set, yet the Java client does not read them**

Setting OpenTelemetry environment variables is only half of environment-based tracing configuration in the Anthropic Java SDK. Whether a client reads those variables depends on how it was built, and some clients never look at them. The deciding detail is one method: only a client built with `fromEnv()` reads the variables. When reviewing client construction, look for that method in the chain:

```java
var client = AnthropicOkHttpClient.builder()
    .fromEnv()
    .build();
```